**Q: I'm new to this. Am I right that the last stage of Anthropic's Claude Code migration process is checking that the new program behaves like the old one?**

Yes. Step 6, the final step in Anthropic's July 2026 guide to AI code migration with Claude Code, compares the programs' behavior across the old and new codebases. By that point the files have been translated, compiled and smoke tested. They are then sharded, meaning split into portions, and the test suite is run against them. Failures go to "fixer agents," which review each failed test against both codebases, the original and the port. Adversarial reviewers then check the fixes those agents make.